Appearing in a file list on the Claude API's beta Files API doesn't mean that a file can be downloaded. An application can check each listed file's metadata before offering a download: a true value means the file can be downloaded, and false, which is the default, means it cannot. In the objects returned by `GET /v1/files` (List Files), this optional boolean field is called `downloadable`.